The `build-agent` skill in Anthropic's Small Business plugin tells Claude to write each new skill in the owner's own terms instead of generic business language. Its example is an owner who calls something "the carrier file": the new skill should say carrier file too. The reason it gives is that a skill full of unfamiliar vocabulary is one the owner will not trust to run unattended.